Anthropic's ap-processor skill, in the Small Business plugin, tells Claude to disclose every bill it holds out of a payment run. Presenting a clean run of 11 bills with no word on the 3 that were held is its bad example. The good example gives each reason, the lateness status and who needs the vendor:

```
Held 3: Johnstone (billed 12, received 8), Grainger (no receiving record),
Watsco (total unreadable). None of these are late yet. Two need the vendor.
```